Claude Platform on AWS serves the Remove a Telemetry Destination Workspace endpoint at the host `aws-external-anthropic.$AWS_REGION.api.aws`, and the request is signed with AWS SigV4 using AWS credentials. This curl command takes `$WORKSPACE_ID` off the workspace list of telemetry destination `$DESTINATION_ID`:

```bash
curl https://aws-external-anthropic.$AWS_REGION.api.aws/v1/organizations/telemetry_destinations/$DESTINATION_ID/workspaces/$WORKSPACE_ID \
    -X DELETE \
    -H 'anthropic-version: 2026-10-21' \
    --aws-sigv4 "aws:amz:$AWS_REGION:aws-external-anthropic" \
    --user "$AWS_ACCESS_KEY_ID:$AWS_SECRET_ACCESS_KEY" \
    -H "x-amz-security-token: $AWS_SESSION_TOKEN" \
    -H "anthropic-workspace-id: $ANTHROPIC_AWS_WORKSPACE_ID"
```

Besides the signature, the command sends the session token in `x-amz-security-token` and an `anthropic-workspace-id` header.